**Controlling how many tokens go into a Claude response**

How can a developer have Claude spend fewer tokens on routine requests, such as tagging short messages, and more on a request that calls for careful treatment? Claude Platform offers a control over the tokens spent on a response, where thoroughness is traded against token efficiency. That control is the effort feature, one of the platform's ways to shape how Claude responds.